# Code review: a Claude Code mod that blocks reads and keeps a tally

The mod under review is a Claude Code plugin with a JavaScript hooks module. It hooks `fs.read`, refuses each call, and records how many it refused in a file that all of the author's sessions update. The whole refusal logic in the hook body is this line:

```js
return { deny: 'File reads are turned off' };
```

**Comment 1: the shape is fine, but confirm the event.** Hooking `fs.read` makes sense because most mods API methods are also events, named after their namespace and method, just like `model.complete` and `ui.open`. Look the event up in the `OpEventOf` type in the declarations for your build. Events listed there accept `next(e)`, `{ deny: reason }`, or `{ value }` from a hook.

**Comment 2: the refusal ignores the caller.** Some API events also fire when Claude Code itself acts, and built-in mods fire them with their own calls. Read `next.origin` first. Claude Code's own actions show `engine` as the plugin and `core` as the tier:

```js
if (next.origin.plugin === 'engine' && next.origin.tier === 'core') {
  return next(e);
}
```

That check covers only the engine. Calls from built-in mods still reach the refusal, so look at `next.origin` for those too and decide whether you really mean to block them.

**Comment 3: the tally is in the wrong place.** The count is saved with `$.fs.write`, which is not atomic. It replaces the file's content in place, and a second process reading at that moment can get a partly written file. Several sessions change this number, so move it to `$.store`.